A cleanup routine for Claude Managed Agents (beta) has to decide, for each session, between removal and archiving, because the Python SDK provides a different call for each. Either way the routine supplies the session's ID, a string that begins with `sesn_`. Removal maps to `client.beta.sessions.delete`, and archiving maps to `client.beta.sessions.archive`.

```python
def clean_up(session_id, archive):
    if archive:
        client.beta.sessions.archive(session_id=session_id)
    else:
        client.beta.sessions.delete(session_id=session_id)

clean_up("sesn_011CZxAbc123Def456", archive=True)
```